"Model IDs and versioning" is the Claude Platform page that explains how model IDs, aliases, and pinned snapshots work. It lives at https://platform.claude.com/docs/en/about-claude/models/model-ids-and-versions. A model ID is the string that identifies a model on a given platform. Claude Sonnet 5.6, for example, is `claude-sonnet-5-6` on the Claude API and `global.anthropic.claude-sonnet-5-6` on Amazon Bedrock (bedrock-runtime). The page is among the references that Anthropic lists for that model.